**Custom roles and connector permissions on Claude Enterprise plans**

A custom role on a Claude Enterprise plan can limit what a member may do with connectors, the links that let Claude act in outside apps. Claude compares the role's permission with the organization-wide action restriction and applies the stricter one. An organization setting of "Always allow" therefore doesn't raise a member whose role is set to "Always ask". These role limits apply only to members whose role is set to "Custom," so an Owner or Admin testing with their own account may not see what those members see.